Subagents in Claude Code that are cut off at the output token limit are handled differently as of version 2.1.325. A subagent in that position is now asked for the whole answer again, written more briefly. Before this improvement, only the end of the answer was returned.